**We moved self-hosted Claude Managed Agents from Docker Compose to Kubernetes. What replaces my old log command when I troubleshoot risk detection?**

On Docker Compose, the command for the server log is:

```bash
docker compose logs migrate cma-server
```

The Kubernetes counterpart is:

```bash
kubectl -n cma-server logs -l anthropic.com/role=server --tail=-1 --prefix
```

The order of work is the same on both: search the server log first, and restart the server only afterward. What to search for depends on the symptom. Try `call failed` when checks fail repeatedly, `risk detection email` when an alert that was due didn't arrive, and `the database has not applied` when risk detection isn't in the console.